**Q: Plugin already installed in Claude Code. How do I see what's in it, and where is it on disk?**

From your shell, run:

```bash
claude plugin details <plugin name>
```

You get a `Component inventory` for the installed copy, covering its skills and commands, agents, hooks with each hook's event, and MCP and LSP servers. It's the same report that the `--plugin-dir` form of the command gives for a cloned plugin before installation.

The installed files live at `~/.claude/plugins/cache/<marketplace>/<plugin>/<version>/`, so the path is built from the marketplace name, the plugin name, and the version. If auto-update is on for that marketplace, Claude Code updates the plugin in the background and the files on disk can differ from those you first reviewed.